**Q: I'm customizing Claude Code's keybindings and assumed a mod's pane has its own `pane:` actions for moving between buttons and fields. Which ones do I rebind?**

Panes reuse the above-prompt actions for that. Claude Code's `Pane` context binds four keys to the same actions as the band above the prompt, the strip where mods draw their controls:

- Tab runs `abovePrompt:next` and focuses the next control.
- Shift+Tab runs `abovePrompt:previous`.
- Enter runs `abovePrompt:press`, which presses a button, submits an input field or picks the highlighted option.
- Escape runs `abovePrompt:leave` and returns focus to the prompt.

A pane's input fields use the `AbovePromptInput` context and its selects use the `AbovePromptSelect` context, the same contexts that cover fields and selects in the band.